Different tools giving different results for the same PDF file was the problem Wiz faced before its Claude Code migration, according to Anthropic's customer story about the cloud security company. The inconsistency came from a split setup. Some environments parsed PDFs with incomplete Go packages. Others ran Python code inside a sandbox that worked like a mini virtual machine, was resource-intensive, hurt performance, and could not be used in every environment. The Python library inside that sandbox was pypdf.